**Rounding coordinates for the National Weather Service**

Coordinates with more than 4 decimal places cause the National Weather Service (NWS) to redirect the request. The Ruby weather server from the Model Context Protocol (MCP) tutorial avoids this by building its points URL with `%.4f`, on top of `NWS_API_BASE` (`"https://api.weather.gov"`):

```ruby
format("%s/points/%.4f,%.4f", NWS_API_BASE, latitude, longitude)
```

That points lookup is only the first step. Its response holds another URL at `properties.forecast`, and a second request to that address retrieves the detailed forecast. Both steps take place in the `call` method of the `get_forecast` tool.